A developer at an equipment manufacturer is building a help assistant on Claude through Amazon Bedrock. The service manual runs to hundreds of pages, yet a typical technician asks something narrow, such as how to replace a filter. Sending the whole manual along with every question seems wasteful to her.

The technique that fits is Retrieval Augmented Generation, or RAG. It is a way of working with large documents in which each document is broken into smaller pieces called chunks. When a question arrives, only the chunks most relevant to it are given to Claude, and the rest of the document stays out of the prompt. For the filter question, her application would pick the pieces of the manual that cover filter replacement and send Claude those pieces together with the technician's question.